An entry in a Claude API domain filter can work for searching and match nothing at all for fetching. The cause is a path after the domain. For one tool, `example.com/blog` correctly takes in `example.com/blog/post-1`. For the other, matching happens on the domain alone, so a path makes the entry unmatchable and the bare domain has to be listed. The tool with subpath support is web search, and the domain-only tool is web fetch.